**Quick sanity check before I pick a host: on which clouds is effort a Messages-API-only feature?**

Four of them. Managed Agents effort is not listed for Amazon Bedrock (bedrock-runtime), Claude Models on Google Cloud (Google managed), Microsoft Foundry (hosted on Anthropic) or Microsoft Foundry (hosted on Azure). On those platforms, effort, the parameter that balances Claude's response thoroughness against token use, is listed for the Messages API alone, as `output_config.effort`.

The Messages API is listed as supporting effort on every cloud platform, although the models vary from one to the next. The clouds that list effort for both the Messages API and Managed Agents are Amazon Bedrock, Claude Platform on AWS and Claude Models on Google Cloud (Anthropic managed).